**Second tunnel client: recovery order after a failure**

The second tunnel client is the extra container that reads the new connect token during a Docker Compose switch for a Claude Enterprise MCP tunnel. When it fails, recover in the same shell, in four steps:

1. Remove the second tunnel client, after reading its logs.
2. Store the old token again if the cause can't be corrected immediately.
3. Correct the cause. For `at capacity`, follow the guidance titled "The tunnel is at capacity".
4. Start again at **Store the new token**, the step that writes the token to `data/connect-token`.